For people using Claude for Manufacturing in Cowork, there is a single way to supply a commercial rate such as the labor rate: the plant sees it during onboarding step 10, says yes, and it is written as a confirmed rate in the `## Plant rates` file. Outside Cowork another route exists as well, an `MFG_*` environment variable, and it takes precedence whenever it is set. The complete rule for both routes is in the plugin's `shared/secret-config.md`.